**Q: Eight-person startup. Which plan for Claude Code, and do we have to talk to sales?**

Claude for Teams is the plan best suited to smaller teams, and it's self-service, so you subscribe on your own. Contacting sales is the route for Claude for Enterprise. Claude for Teams includes:

- Collaboration features
- Admin tools
- SSO (single sign-on)
- Billing management
- Server-managed settings, which let you configure Claude Code across the whole organization

Your eight people get Claude Code as well as Claude on the web. After subscribing, you invite them from the admin dashboard, and each person installs Claude Code and logs in with their claude.ai account. Domain capture, role-based permissions, and the compliance API are additions that come with Claude for Enterprise.